"Overreliance on certain sections" and "ignored content" are opposite usage signals in an Agent Skill, which pairs a main `SKILL.md` file with bundled files that Claude reads as needed. Overreliance appears when Claude repeatedly reads the same file, and the author should then consider whether that content belongs in `SKILL.md` instead. Ignored content is a bundled file that Claude never accesses. Such a file might be unnecessary, or the main instructions might signal it poorly.